# Glossary for prompting Claude Opus 4.8

**House style.** The consistent look that Claude Opus 4.8 gives slide decks and web UIs by default. Its parts are a warm cream/off-white background (about `#F4F1EA`), serif display type (Georgia, Fraunces, Playfair), italic word-accents and a terracotta/amber accent. Editorial, hospitality and portfolio briefs suit it; dashboards, dev tools, fintech, healthcare and enterprise apps do not.

**AI slop.** A name users give to generic design patterns in generated interfaces. This compact block steers Claude Opus 4.8 away from them and works well alongside prompts aimed at design variety:

```text
<frontend_aesthetics>
NEVER use generic AI-generated aesthetics like overused font families (Inter, Roboto, Arial, system fonts), cliched color schemes (particularly purple gradients on white or dark backgrounds), predictable layouts and component patterns, and cookie-cutter design that lacks context-specific character. Use unique fonts, cohesive colors and themes, and animations for effects and micro-interactions.
</frontend_aesthetics>
```

**Literal instruction following.** Claude Opus 4.8 takes a prompt at its explicit wording, most of all at lower effort levels, and infers no request that was never made. The gain is precision and less thrash. It generally performs better in API use cases with carefully tuned prompts, in structured extraction, and in pipelines built for predictable behavior.

**Subagent.** A helper agent to which the main model hands part of a task. Claude Opus 4.8 tends to spawn fewer by default, and explicit guidance in the prompt about when subagents are desirable changes that.

**Validation-forward phrasing.** Wording that leads by affirming the user. Claude Opus 4.8 keeps it minimal, uses emoji sparingly, and tends toward direct, opinionated prose. A product with a warmer or more conversational voice can add: "Use a warm, collaborative tone. Acknowledge the user's framing before answering."